**If I close a matter in the employment-legal plugin, the files get deleted, don't they? I'd want them later for a conflicts check.**

They are kept. In the employment-legal plugin of Anthropic's claude-for-legal repository, `/employment-legal:matter-workspace close <slug>` archives a matter and never deletes it. The slug is the matter's short identifier and folder name. Closing logs the close date in the matter's `history.md` and moves the folder from `matters/<slug>/` to `matters/_archived/<slug>/`, both under `~/.claude/plugins/config/claude-for-legal/employment-legal/`. A closed matter is no longer active, but it remains readable for retention and conflicts purposes. Closing `vendor-xyz-nda`, for example, leaves its files in `matters/_archived/vendor-xyz-nda/`, where you can still read them for your check.